Signing in with Claude is a Beta Service on Claude Platform, meaning prerelease software. A developer receives it under their agreement with Anthropic, such as the Commercial Terms of Service, together with the Service Specific Terms. For as long as the beta lasts, its endpoints, parameters, and behavior can change, and the service might not be suitable for production use.